**Q: Once I've got the amendment history, what's next? Does the skill point anywhere else?**

It does. After producing its output, the amendment-history skill in Anthropic's claude-for-legal commercial-legal plugin tells Claude to offer three follow-ups. The first is "Want me to trace another provision?" The second is "Want a full playbook review of the current agreement as amended?", which routes to the plugin's vendor-agreement-review skill. The third is "Want a stakeholder summary of the key changes?", which routes to the stakeholder-summary skill. The playbook in the second offer is the team's own set of positions, which the plugin learns through its cold-start interview on first use.